A sales rep recorded himself filing one expense claim and now has another with a different amount. He asks whether he must record everything again.

He does not, according to an illustrative example in Anthropic's "Best practices for computer and browser use with Claude" (May 13, 2026). Its saved workflow, a recorded five-step demonstration named "Submit Expense Report", enters the value "150.00". A user later says "Submit my expense report for the team lunch ($85.50)". The playback service builds a prompt from the demonstration context, all five annotated screenshots and the specific values in the new request. Claude sees where to click and what sequence to follow, and adapts amounts and descriptions to the current task. The article covers the Claude 4.6 family and Opus 4.7.

If input token count makes a workflow too long for this to be practical, Anthropic suggests compacting it first, before using it as an example.